**Where does the signing key go?**

*I see `unwrap()` takes a body and headers but no secret. How does it check that a wake-up webhook for my Claude Managed Agents self-hosted worker is authentic?*

In Python, the client reads the signing key from the `ANTHROPIC_WEBHOOK_SIGNING_KEY` environment variable, so you set that variable and leave the key out of the call. `unwrap()` verifies the delivery and returns the parsed event. Give it the raw request body, decoded to a string, along with the headers:

```python
event = client.beta.webhooks.unwrap(raw.decode(), headers=headers)
```

The TypeScript SDK has the matching method, with headers passed in an options object:

```typescript
client.beta.webhooks.unwrap(body, {headers})
```

After verification, a `session.status_run_started` event is your signal to drain the environment's work queue.